**Q: I only have a personal Claude account for chatting. Is that enough to build "Sign in with Claude" into my side project?**

You need more than that as the developer. Building Sign in with Claude, the beta feature that lets people log in to your application with a Claude account, requires a Claude Console organization on the first-party Claude API (`api.anthropic.com`). Check that before you start, then register your product as an OAuth app and get its client ID. The requirement applies to you. Your users don't need a Claude organization for a sign-in that asks only for their account identifier, email address and name, unless the app is limited to your organization.